A food bank's fundraising tool drafts grant applications from annual reports using the Claude API. One draft mentioned a mobile pantry program that the charity has never run. The developer wants unsupported statements taken out, with a visible sign wherever something was cut.

Claude can check its own draft after writing it. The prompt asks it to find a supporting quote for each claim and to retract any claim for which it cannot find one.

```text
Draft a grant application using only information from these reports.
<documents>
{{DOCUMENTS}}
</documents>

After drafting, review each claim. For each claim, find a direct quote from the documents that supports it. If you can't find a supporting quote for a claim, remove that claim and mark where it was removed with empty [] brackets.
```

Each `[]` shows staff where a claim was dropped. This check reduces hallucinations (incorrect or context-inconsistent text) but does not eliminate them, so critical facts still need validation.